**The `timeout` field for HTTP MCP servers**

`timeout` in a Claude Code `.mcp.json` server entry raises the time an HTTP MCP server is given, and its value is in milliseconds. Without it, Claude Code allows an HTTP server 60 seconds to begin responding. A deployment server whose `status` tool waits up to five minutes therefore gets ten minutes:

```json
"timeout": 600000
```

The same value also caps that server's other tools, including `release` and `rollback`, so increase it if either might run longer.